Priya, a backend developer at an insurance firm, is writing the small web service that hands each employee their own settings for the Claude for Office add-in. Before coding, she wants to know what the incoming call looks like.

That service is the bootstrap endpoint, an HTTPS handler that the admin hosts and the add-in calls at startup. The `claude-for-msft-365-install` plugin's bootstrap command gives the request shape:

```
GET <bootstrap_url>                            # exactly as configured
Authorization: Bearer <entra_token>            # only if entra_sso=1 in manifest
X-Claude-User-Agent: claude-<app>/<version>    # always sent
```

The add-in uses the URL exactly as configured, with nothing substituted into it. `X-Claude-User-Agent` arrives on every call. The `Authorization` header, which carries the user's Entra token, arrives only when the add-in manifest sets `entra_sso=1`, so Priya checks the manifest before deciding whether her handler can expect a token.